**`agent.tool_result` with `is_error` set to `true`**

`agent.tool_result` is the event that the Claude Managed Agents (beta) server writes to close a built-in tool call in a session with async tools. Its relevant fields, with the others omitted:

```json
{ "type": "agent.tool_result", "is_error": true }
```

MCP tool calls get `agent.mcp_tool_result` instead, and calls to the agent's custom tools get `user.custom_tool_result`. The flag is `isError` in Java and PHP and `IsError` in C# and Go. An answer for a closed call changes nothing about it, though the thread can go `running` and idle again.